**Will renaming a live app drop a customer's $300 USD limit to $50 USD?**

No. A customer who set $300 USD a month, or no limit, keeps that setting when the developer renames a live Linked billing app (Claude Platform OAuth, beta) and the edit goes to review. What changes is how new cap settings work: from submission until Anthropic approves, they can be $50 USD at most, and a cap can't be removed. A rejection leaves those restrictions in force. They are the testing cap rules, and approval of the change is what stops them.